# How to set Claude Code managed settings for one RBAC Group

An administrator can give a single RBAC Group its own Claude Code managed settings through the Claude API. The endpoint is `POST /v1/organizations/claude_code/managed_settings/rbac_groups/{rbac_group_id}`, and the same call both creates a group's settings and replaces settings that already exist. It belongs to the Claude Code Managed Settings API, which is in beta and open to Claude Enterprise organizations only.

**1. Prepare a key.** The call accepts an organization-level Admin API key that carries the `write:claude_code_managed_settings` scope.

**2. Look up the group.** Fetch the group's ID from the RBAC Groups API. The ID starts with `rbac_group_` and goes into the URL as `rbac_group_id`. You do not need a second key for the lookup, because one key can hold `read:rbac_groups` alongside the write scope.

**3. Add the beta header.** Send `anthropic-beta: ce-claude-code-managed-settings-2026-10-06` on every request. If the header is missing, or if your organization has not been enabled for this beta, the API answers `404`.

**4. Send the settings.** This request gives the group a permission rule that denies reading `.env`:

```bash
curl https://api.anthropic.com/v1/organizations/claude_code/managed_settings/rbac_groups/$RBAC_GROUP_ID \
    -H 'Content-Type: application/json' \
    -H 'anthropic-version: 2026-10-21' \
    -H 'anthropic-beta: ce-claude-code-managed-settings-2026-10-06' \
    -H "Authorization: Bearer $ANTHROPIC_API_KEY" \
    -d '{
          "settings": {
            "permissions": {
              "deny": [
                "Read(./.env)"
              ]
            }
          }
        }'
```

Before running it, set `RBAC_GROUP_ID` to the ID from step 2 and `ANTHROPIC_API_KEY` to the Admin API key from step 1. The key travels as a bearer token in the `Authorization` header.